A month of error-free logs convinces the maintainer of an astronomy-club Q&A bot that its habit of trimming old tool results is harmless. The bot uses Claude Sonnet 5.5.

Quiet logs prove little here. Preserved thinking checks that replayed `thinking` blocks still match the conversation that produced them, but when the enforcement field (`drop_block` or `error`) is unset, a request can come back with no dropped blocks and no 400 despite an edited history. To see the edits, the maintainer can replay test conversations with `drop_block` set, or send the preserved-thinking header alone and log `thinking_mismatch_allowed` entries.

Some models enforce the check by default: the 5.6 models, Claude Fable 5.2, Claude Mythos 5.2, and Claude Mythos 5.1 on the Claude API, Vertex and Foundry. On those, a request with the header alone still gets the 400.